Nadia left a coding session running in the Desktop app on her home computer and now follows it from a browser at a coworking space. She wants fast mode on and is about to type `/fast on`.

For her setup, that command is the wrong route. She is using Remote Control, which connects claude.ai/code or the Claude mobile app to a local Claude Code session. When the session runs in the Desktop app or in server mode (started with `claude remote-control`), fast mode is turned on with the **Fast mode** switch in the model menu at claude.ai/code instead of `/fast on`.

Two cautions apply. The switch takes effect right away, so she should check the cost of fast mode first. It also requires the session on her computer to run Claude Code v2.1.340 or later.